**Catch-up items for an automatic copy from an older version**

If the automatic copy of earlier third-party sessions in Claude Desktop on 3P ran on a version before 5.11492.0, some items that never arrived can come later. The first time the app starts on 5.1231.0 or later, it brings your projects' sidebar pins and the custom groups of your sessions. With the automatic copy still on, it adds earlier versions of your live artifacts. In that case it also brings your projects, scheduled tasks, and instructions if you had no earlier sessions.